**Working from the release line instead of the main one**

Priya, a QA lead at a payroll software company, notices that her agent keeps testing the team's everyday development code. She needs it on the upcoming release, and sometimes on one exact snapshot where a bug was reported.

Her Managed Agents deployment, created with the Claude API's beta `POST /v1/deployments`, mounts the code through a `github_repository` resource. When that resource's optional `checkout` field is omitted, the repository's default branch is used. To follow the release, she names a branch:

```json
{
  "type": "github_repository",
  "url": "https://github.com/example-co/payroll",
  "authorization_token": "GITHUB_TOKEN",
  "checkout": {"type": "branch", "name": "release-4.2"}
}
```

For the exact snapshot, she uses a commit:

```json
"checkout": {"type": "commit", "sha": "9fceb02d0ae598e95dc970b74767f19372d61af8"}
```

The `sha` is the full commit SHA, made of hexadecimal characters and 7 to 64 characters long. The token is there because her repository is private.